**Troubleshooting: a session does not use the agent's effort level**

*Applies to:* Claude Managed Agents (beta), where an agent is a reusable configuration that sessions reference by ID.

*Symptom.* An agent was defined with a specific effort level, but one session that overrides the model does not inherit it. The agent's `model` field looks like this:

```json
{"id": "claude-opus-5-6", "speed": "standard", "effort": "high", "inference_geo": "global"}
```

The session's override named only a model ID, for example `"claude-sonnet-5-6"`.

*Background.* The `model` field, which every agent must have, takes one of two forms. It can be a plain model ID string such as `"claude-opus-5-6"`, or an object like the one above that carries `speed`, `effort` and `inference_geo` beside `id`. Five agent fields can be overridden for a single session while the stored agent remains as it was: `model`, `system`, `tools`, `mcp_servers` and `skills`.

*Cause.* A session-level `model` override does not merge with the agent's `model` object. It replaces the whole object, so the agent's `effort` value is not carried into that session.

*Fix.* State the effort inside the override's own `model` object:

```json
{"id": "claude-sonnet-5-6", "effort": "high"}
```

*If the change should be permanent.* An override affects one session only. To change the model for the agent itself, update the agent. The `version` number shows that this happened: it begins at 1 and increments whenever an update changes the agent.